# Decision guide: picking a credential method for Claude Platform on AWS in Claude Desktop on 3P

Claude Desktop on 3P, the desktop app configured for third-party inference, can authenticate to a Claude Platform on AWS workspace in four ways. Start from who uses the app and what their devices have.

**Should each person sign in as themselves, without AWS tools installed?** Choose AWS sign-in and supply your IAM Identity Center details. People sign in through your organization's IAM Identity Center, and their own AWS credentials sign every request, so no key is shared. An admin creates a permission set with an inline policy in the IAM Identity Center console, then assigns that permission set and the people who need access to the AWS account that has the workspace.

**Do your developers already use the AWS CLI?** Choose an AWS profile, which needs a named profile on each device.

**Are you only trying the connection?** An API key in the configuration works. Everyone shares one long-lived key, so requests aren't tied to individual people.

**Is storing a key in the configuration ruled out?** Choose a helper script, a script on each device that prints the key.

Two side effects can tip the choice. The first is the model list: an API key or helper script lets Claude Desktop find the models your workspace offers, while AWS sign-in and AWS profiles require you to list models yourself. The IDs match the Claude API's, such as `claude-sonnet-5-5`.

The second is scale. With **Credential kind** set to **Static API key**, an exported configuration file contains the key in plain text, and deploying that file places the key on every device. For many devices, use AWS sign-in or a helper script that prints a short-term key.